"Install as app" is the beta Claude Desktop command that installs an artifact as a desktop app. Open the artifact in the main window, open its title menu or right-click it, select "Install as app," then select "Install." The command can also be under Details or Share, and an artifact can build its own install button when asked. Claude asks for confirmation on every path. If the command is missing, update through Claude > Check for Updates on macOS or Help > Check for Updates under ☰ on Windows. On Team and Enterprise plans, ask an owner whether it's on. Some kinds of artifacts can't be installed.